Ahead of a design review, a project lead notices that some of her top binders scored lower in the last round of prediction than they did during screening. She wonders whether to show only one set of figures. Binder Gauntlet, the miniprotein binder design guide in Anthropic's anthropics/life-sciences repository, calls for both. The last round is step 6 of its step catalogue, a pass with a held-out predictor that was not used in steps 3–5. Its numbers belong in the report beside the screening numbers, and where the two disagree, the report says so. The catalogue ties this to section 9 of the Binder Gauntlet guide, the part that explains what good results look like and what to check by hand.